`client.beta.files.delete(id)` is the SDK method for the Delete operation of the Claude Platform Files API, the API that manages files for Claude Managed Agents sessions. It deletes the file identified by `id`. The underlying HTTP request is `DELETE /v1/files/{id}`, with the file's ID in the path. In TypeScript:

```ts
await client.beta.files.delete(id);
```